**Exact commands, please: inspect and remove the second tunnel client after a failed connect token change. Claude Enterprise MCP tunnel, Compose host.**

Two commands, in this order:

```bash
docker logs "$NEW"
docker rm -f "$NEW"
```

The first shows why the second tunnel client failed, and the second removes its container. `$NEW` was set during the switch, when you scaled to two clients:

```bash
OLD=$(docker compose ps -aq tunnel-client)
docker compose up -d --no-deps --no-recreate --scale tunnel-client=2 tunnel-client
NEW=$(docker compose ps -aq tunnel-client | grep -v "$OLD")
```

Because both recovery commands depend on that variable, type them in the shell you used for the switch. Your old tunnel client keeps serving meanwhile, but a restart makes it read the token now stored in `data/connect-token`.